**Field names by SDK: what Go, C#, Java and PHP developers see when a sandbox call is refused**

Two settings come up often when code in a `limited` cloud sandbox of Claude Managed Agents (beta) has a Claude API call rejected, and both are spelled differently depending on the SDK. A `limited` sandbox is one whose network access is restricted.

| Setting | Default spelling | Java, PHP | C#, Go |
| --- | --- | --- | --- |
| Hosts the environment allows | `allowed_hosts` | `allowedHosts` | `AllowedHosts` |
| Field set on a vault credential request | `auth` | `auth` | `Auth` |

Knowing the spelling helps in finding the line of code, but only one kind of error points at the host list. When a 403 names a blocked host, review which hosts the environment permits. A refusal that the Claude API itself issues because of the sandbox stays in place no matter how many hostnames are added.

Consider a Go program that sends a vault credential request and gets a 403 opening with `Requests sent from a sandbox with restricted network access are not allowed to set`. The cause is what the request put in `Auth`, and editing `AllowedHosts` has no effect on it.

The same holds for `Access restricted by network policy. Contact IT Administrator.` Its wording sounds like a host problem, yet the Claude API returns it, with status 403, for restricted calls that none of the vault or memory messages cover.

In both cases the call belongs outside the sandbox, so move it there. Switching the environment to `unrestricted` networking is the wrong response, since it lets anything inside the sandbox leave it.